Kwame maintains a command-line tool that walks through his nonprofit's Claude Workspaces page by page. To continue, it digs into the results array, pulls out the final object's ID and saves it for the following request.

The response already supplies that value. A List Workspaces response from the Claude API (`GET /v1/organizations/workspaces`, beta organization API) includes `last_id`, the last ID in the `data` list, which can be sent as the `after_id` query parameter to get the next page. It also includes `first_id`, the first ID in `data`, which can be sent as `before_id` to get the previous page.

Both fields are typed as string or null, so his tool must handle a null before building another request. The `has_more` boolean says whether further results exist in the requested direction. If he adds the `user_profile_ids[]` filter, `before_id` isn't accepted and only forward paging remains.